**If I allow `*` in Claude Tag, is anything still out of reach?**

*I figured allowing every host removes all network limits for Claude.*

Three kinds of access stay closed to allow entries when the environment is one that Anthropic hosts, whatever host the entry names. An allow entry there can't give Claude access to HTTPS on a port other than 443, to a non-HTTP protocol such as SSH, or to a private network address. Putting another port number in `ports` doesn't change the HTTPS limit, even though the field takes values from 1 to 65,535. Allow entries are domain entries on a Bundle, managed through the Claude Tag API, which is in beta and open only to Claude Enterprise organizations.